A data scientist on a two-person team needs to label a very large set of product listings by category and then run an extensive round of tests comparing model outputs. The team has no one to build and maintain servers for a job that size.

Anthropic points to scalability for big data as a benefit of its Message Batches API, which processes large volumes of queries asynchronously. According to Anthropic, the API handles large-scale tasks without infrastructure concerns, and it names three examples: dataset analysis, classification of large datasets and extensive model evaluations. Her labeling job is classification of a large dataset, and her tests are a model evaluation. Both can be submitted as batches, with Anthropic handling the processing instead of her team.